An agent that already edits files, searches the web or runs commands can gain state that survives from one conversation to the next without any change in how those tools act. In the Claude API, the step is to put one more entry, `{ "type": "memory_20250818", "name": "memory" }`, into the `tools` array that lists the existing tools. That entry is the memory tool, and combining it with any other tools produces what is called a long-running agent.